**Design note: why MCP leaves three `_meta` keys unprefixed**

*Context.* The Model Context Protocol (MCP) has a DNS prefixing convention for keys in the `_meta` field. OpenTelemetry trace context also travels in `_meta`, under the plain names `traceparent`, `tracestate` and `baggage`.

*Decision.* MCP proposal SEP-414, created 2025-04-25 and Final, documents those three keys as an exception to DNS prefixing. The stated reason is compatibility, both with existing implementations and with the OpenTelemetry semantic conventions.

*Motivation.* Before SEP-414, propagating trace context via `_meta` was described in other places but not in an MCP specification. Leaving this shared concern undocumented could have let differing interpretations materialize. Writing it down enables interoperability across existing and new implementations. It also allows dependent work to be completed, which includes SEPs built on the pattern and SDKs in and outside the MCP organization, such as Logfire and ToolHive.

*Related proposals.* SEP-414 names two:

| Proposal | Topic | Relation to SEP-414 |
| - | - | - |
| SEP-2028 | Forwarding `_meta` values to HTTP headers | Builds on SEP-414 |
| SEP-1788 | Reserved keys in `_meta` | Should be updated with `traceparent`, `tracestate` and `baggage` when SEP-414 is implemented |

*Parallel work.* The Agent Client Protocol (ACP) has equivalent documentation changes for trace context propagation. SEP-414 refers to them as agentclientprotocol/agent-client-protocol#297.